**Q: We've run Snowflake for years, and a colleague mentioned that the Snowflake plugin for Claude works with Cortex Agents. Did she get that right?**

She did. The Snowflake MCP server, which is the product behind the "Snowflake" entry in the Claude marketplace, supports Cortex Agents, and Cortex Agents also appears among the tools named on that entry. The listing ties a specific benefit to this support. In its words, "With support for Cortex Agents, the Snowflake MCP server empowers teams to unlock deep insights from their data." The statement about deep insights is the listing's characterization of what teams gain from the support.